A business analyst at a furniture maker wants a count of the claude.ai chats started in February. His first draft downloads the whole list and throws away rows outside the month.

`GET /v1/compliance/apps/chats`, among the Claude API's compliance endpoints, can filter by time itself. The `created_at` and `updated_at` query objects each take four bounds as RFC 3339 date-times: `gt` (after), `gte` (at or after), `lt` (before) and `lte` (at or before). For February he includes the first instant of the month and excludes the first instant of March:

```http
GET /v1/compliance/apps/chats?created_at.gte=2026-02-01T00:00:00Z&created_at.lt=2026-03-01T00:00:00Z
```

In an org-wide query like this one, which omits `user_ids[]`, the filter must match `order_by`, and the default `created_at` does. Combining `updated_at.*` filters with `user_ids[]` is deprecated and rejected after 2026-09-22.